Following an acquisition, a threat-intelligence vendor plans to resume its archived Claude Mythos 5.2 analyst sessions under the parent company's unrelated account. To shrink the archive, an engineer also proposes deleting the model's reasoning entries that contain nothing.

Both plans touch `thinking` blocks, the parts of a Messages API response that carry the model's reasoning. With Claude Mythos 5.2, these blocks go back to the API unchanged on every turn, and that includes the empty ones, so the archive should keep them all. The account matters as well. The API drops Claude Mythos 5.2 thinking blocks that a different account produced, so sessions resumed under the unrelated account lose those blocks. Replay each stored conversation through the account that produced it, or through an account linked to that one.